**Q: I'm new to MCP servers. When the upstream API sends back a bad HTTP status, what text does Anthropic's example give to the caller?**

The `_handle_api_error` example, a shared error-formatting helper in the Python MCP server guide of Anthropic's mcp-builder skill, checks for `httpx.HTTPStatusError` and gives three status codes their own messages: 404 (resource not found), 403 (permission denied) and 429 (rate limit exceeded). Every other status gets a generic message that ends with the code.

```python
if isinstance(e, httpx.HTTPStatusError):
    if e.response.status_code == 404:
        return "Error: Resource not found. Please check the ID is correct."
    elif e.response.status_code == 403:
        return "Error: Permission denied. You don't have access to this resource."
    elif e.response.status_code == 429:
        return "Error: Rate limit exceeded. Please wait before making more requests."
    return f"Error: API request failed with status {e.response.status_code}"
```